`TRANSIENT_ERRORS` is the set of exceptions, found in `lib/_retry.py` of Anthropic's Python SDK repository (anthropics/anthropic-sdk-python), that retry loops in helper code are expected to catch. The repository's contributor guide, CLAUDE.md, states the rule as "Catch `TRANSIENT_ERRORS`, not `Exception`." Its reason is that a loop catching `Exception` would also retry programming errors.